**Annotated Python: labeling Compliance API Activity Feed entries by scope**

This plain Python helper tags each activity from `GET /v1/compliance/activities` with two independent properties.

```python
COPIED = {
    "sso_login_succeeded", "magic_link_login_succeeded",
    "social_login_succeeded", "user_logged_out",
    "sso_login_failed", "magic_link_login_failed",
    "org_sso_toggled", "org_domain_sso_enforcement_updated",
    "org_connector_domain_guard_updated",
    "org_compliance_api_settings_updated",
}

ACCOUNT = {
    "magic_link_login_succeeded", "social_login_succeeded",
    "user_logged_out", "account_deleted",
    "trusted_device_enrolled", "trusted_device_credential_rotated",
    "trusted_device_revoked", "step_up_authentication_succeeded",
    "step_up_authentication_failed", "step_up_credential_enrolled",
    "claude_user_settings_updated",
}

def label(activity):
    kind = activity["type"]
    return {
        "account_level": kind in ACCOUNT and activity["organization_id"] is None,
        "copied_type": kind in COPIED,
    }
```

`COPIED` lists every type that the feed duplicates from the parent organization to linked organizations. Membership means a copy is possible, not that one exists: activities earlier than December 2026 were never copied, and the feed does not backfill them.

`ACCOUNT` lists types that belong to a member's account. The `None` test matters because a `claude_user_settings_updated` entry with an `organization_id` is that organization's activity, and a copy also names an organization.

The function returns two flags because the sets intersect. Email-link sign-ins, social sign-ins, and sign-outs are in both, and as account-level activities they are recorded only for members on domains the parent organization has verified. No `sso_login_*` type is in `ACCOUNT`, though two are in `COPIED`.

The helper does not work out who receives a copy. Sign-ins and sign-outs reach the member's organizations, failed sign-ins reach those of the member with the email address used, and security setting changes reach each organization the setting applies to. An organization whose settings page was used for the change holds the original instead. Unrecognized types get two `False` values and pass through.